**Q: How do I take back the access I gave a Claude custom connector?**

You have two routes, and you can use them at any time. The first is on Claude's side: disconnect the connector in Claude's settings. The second is on the other side: go to the security settings of the third-party service you connected and revoke the access there. A custom connector links Claude to an outside application through a remote MCP (Model Context Protocol) server, and you typically grant it specific permissions during an OAuth sign-in, which lets Claude act in the app on your behalf without seeing your password. Those granted permissions aren't permanent, and either route withdraws them.